**If someone finds my Telegram bot, can they send instructions to my Claude Code session?**

Not by direct message, unless you've added them. A channel in Claude Code (a research preview feature) is an MCP server that pushes events such as chat messages into a session you already have running. The Telegram, Discord, and iMessage channel plugins each keep a sender allowlist and check every direct message against it. A direct message from another person reaches your session only after you have put that person on the list. Knowing the bot's username is therefore not enough for a stranger's direct message to get through to Claude.